Rolling back self-hosted Claude Managed Agents after an upgrade from 0.16.0 or earlier can permanently end a session that stored an MCP result above the old 100 KiB limit. Deployments whose agents use MCP servers avoid this by retaining that cap, which means giving `mcp.max_result_bytes` the value `102400`. The cap can go once two conditions hold: staying on 0.20.0 is certain, and server memory can handle results as large as 8 MiB.